**Trying metadata-based staging before federation is set up**

You want to create a Claude Managed Agents session (beta) with `s3://my-bucket/data.csv` recorded in its `metadata`, yet no identity token exchange exists for your workload. The request can still be made. A Workload Identity Federation access token read from `ANTHROPIC_AUTH_TOKEN` is one way to authenticate a cURL call, but the Claude API recognizes other credentials too. One of those alternatives is an API key.